**Two limits compared: session budgets and approvals under async tools**

Developers who enable async tools in Claude Managed Agents (beta) often want to limit what the agent spends and what it does. The feature lets the agent keep working while tool calls are open, and each kind of limit has a condition to know in advance.

**Spending.** Async tools can add runtime and token costs. A session budget limits that cost, but only if it is part of the create request, because a budget can't be added to a session that already exists. The amount is in cents, so "500" means $5. The `async_tools` setting is equally final once the session is created. This Python request turns the feature on and sets no budget, so the session will never have one:

```python
session = client.beta.sessions.create(
    agent=agent.id,
    environment_id=environment.id,
    async_tools={"type": "enabled"},
)
print(session.id, session.async_tools.type)  # sesn_01... enabled
```

The printed ID begins with `sesn_`, and the type reads `enabled`. Java and PHP name the field `asyncTools`, while C# and Go name it `AsyncTools`.

**Actions.** An approval is narrower than it might appear. When a call waits on the client for a decision, that call is held and the agent's other work goes on. A design that treats a pending approval as a stop for the whole agent needs another look before the feature is enabled.

| | Session budget | Approval |
| --- | --- | --- |
| Purpose | Limit cost | Hold a call for a decision |
| Timing | Create request only | Answered when the call's event arrives |
| Caveat | Can't be added later | Other work isn't stopped |

Whichever limits are used, the client must handle every custom tool that the agent has and every call that can need confirmation.